Seven calendar days is the window that a team has to report its findings to Anthropic after a Safety Case is created. The count is in calendar days and starts from the `created_at` value on the Safety Case. Once the team has investigated the flagged messages, it sends a single request inside that window. That request is the response operation of the Safety Cases API, which is in beta.